**Q: The Rillet plugin is read-only, right? I assumed Claude could look at my ledger but never change it.**

No, the Rillet plugin in the Claude marketplace gives Claude both read and write access, so Claude can take action directly in your books. The listing pairs that access with a review step: any entry Claude creates can route through Rillet for you to approve before it posts, with a full audit trail. The wording is "can route through Rillet", so the listing presents approval routing as something available and does not say that every entry is always held for approval. If Claude creates a journal entry and it is routed this way, you approve it before it is posted.